Searching the AWS CLI help for a way to see which clients qualify, a developer at a grant-writing service wonders whether Amazon Bedrock has its own procedure. The service offers Claude to nonprofits and wants to let some of them control where retained conversations are stored.

For Enterprise Frontier Safeguards (EFS), the eligibility check on Amazon Bedrock is the same as on Claude Platform. It starts by getting the ID of Anthropic's newest eligibility list. In the Anthropic Python SDK, the call is in the beta namespace:

```python
import anthropic

client = anthropic.Anthropic()

page = client.beta.user_profiles.eligibility_lists.list(
    policy="efs_edc_20261119",
    limit=1,
)

for version in page.data:
    print(version.id, version.file.size_bytes, version.file.sha256)
```

The printed `id` starts with `elst_`, and each entry also reports the list file's `file.size_bytes` and `file.sha256`. The developer keeps that ID, because the attestation made when creating the nonprofit's user profile refers to it.